Every review cycle, people analyst Fatima exports salaries from her company's employee records system, tidies the file and hunts for staff whose pay looks out of line. She would like to skip the export. The `/comp-analysis` skill in Anthropic's HR plugin covers this when an `~~HRIS` connector is connected. The name is a placeholder for the company's HRIS, its human resources information system.

With that connection, the skill has Claude pull current employee compensation data for band analysis, which shows where each person's base falls against the band's minimum, midpoint and maximum. It also has Claude identify outliers and retention risks automatically. These steps are conditional on the connector. If it is not connected, Fatima can still upload a CSV or paste her comp bands.